Lucía edits a gardening newsletter and gave her agent a flat rule: "Keep every paragraph to two sentences." The agent obeys even when a planting procedure needs three, and the result reads chopped up.

Her rule sits in an Agent Skill, a `SKILL.md` file of instructions, and it governs a flexible part of the job. For flexible instructions in Agent Skills, explaining the reason can work better than a rigid directive. An agent that understands what an instruction is for makes better decisions when the context changes. Lucía rewrites the line: "Keep paragraphs short, because most subscribers skim on their phones." The agent now has a purpose to weigh against each case. This advice applies to tasks that tolerate variation, while fragile operations in a skill still call for prescriptive wording.